The **How it works** screen explains who pays. It is part of Anthropic's approval page for Linked billing, a beta feature of the Claude API that connects a customer's Claude organization to a developer's app. The person approving reads that their organization pays for the app's usage at the organization's own rates, then clicks **Continue** to move on through the approval.